**Q: After upgrading the TypeScript Agent SDK, harmless read-only commands like `ls $HOME` are being denied in my `dontAsk` agent. I thought read-only Bash always went straight through.**

Version 0.3.347 of the Claude Agent SDK for TypeScript made a breaking change here. Read-only or `acceptEdits` Bash commands go to the `canUseTool` callback when they contain any of these:

- `$`
- brackets
- comments
- assignments
- newlines
- non-ASCII letters

Under `dontAsk`, or when no callback is provided, such commands are denied. Your example contains `$`, so `dontAsk` denies it. To let such commands be approved, supply a `canUseTool` callback and use a mode other than `dontAsk`.